Rafael works in long Claude Code sessions with breaks between prompts, so he opts in to keeping his prompt cache for an hour. He connects through an LLM gateway with `ANTHROPIC_BASE_URL`, and he learns that the gateway's operator filters header values against a short list.

That filter matters for the one-hour prompt cache TTL. In the Anthropic Messages format, which `ANTHROPIC_BASE_URL` selects, Claude Code requests it in two places: the `ttl` field in `cache_control`, and an `extended-cache-ttl` value in the `anthropic-beta` header. The gateway must forward that value, so Rafael should ask the operator to pass `anthropic-beta` through unchanged.

Other connection methods involve no beta value. In the Amazon Bedrock or Google Cloud's Agent Platform format, and with sign-in to a Claude apps gateway, Claude Code requests the one-hour TTL through the `ttl` field alone.